**Do I need a paid or business plan to use plugins in Claude? And what is a plugin, really?**

No particular plan is required, because plugins in Claude are available on all plans. A plugin is a single package that bundles skills, connectors, and sub-agents together so that Claude works the way a role, a team, or a company needs it to. The practical benefit is setup time. Without a plugin, you would configure each skill and each connector yourself, one piece after another. With a plugin, those pieces arrive together, and you have a ready-to-go setup starting from your first conversation.